Pull requests pile up at a company that makes scheduling software for dental offices, and one engineer wants an agent that can open them on GitHub. He is unsure where the connection goes and whether his token belongs in the agent's setup.

In Claude Managed Agents (beta, header `managed-agents-2026-04-01`), the agent declares the GitHub MCP server under `mcp_servers` and gains its tools through an `mcp_toolset` entry in `tools`. With the Python SDK:

```python
agent = client.beta.agents.create(
    name="Scheduler PR Helper",
    model="claude-opus-5-6",
    system="You prepare pull requests for a scheduling app.",
    mcp_servers=[
        {
            "type": "url",
            "name": "github",
            "url": "https://api.githubcopilot.com/mcp/",
        },
    ],
    tools=[
        {"type": "agent_toolset_20260401"},
        {"type": "mcp_toolset", "mcp_server_name": "github"},
    ],
)
```

The `mcp_server_name` value repeats the server's `name`, here `github`. As for his token, it does not go in this definition: the agent holds the server's URL and no authentication token.